**A higher bill after moving to Claude 5 or a later model**

The same Claude API code can cost more once its model changes. If the old model had thinking off by default and the new one is Claude 5 or later, the new model thinks without being asked, and those tokens are charged as output. Reducing effort is the way to bring the cost down. To measure the result, record how many tokens went to thinking at the old and new settings. That count is in the response field `usage.output_tokens_details.thinking_tokens`.